Trimming or editing the history is tempting once a refused turn contains leftover text and unanswered tool calls next to a second model's output. On later Claude API requests, do neither to complete blocks: each one is returned in `messages` in the form it arrived. Cleanup of repeated text happens in the display, and the API skips result-less tool calls that precede the `fallback` block in that `assistant` message. The requirement comes from the fallback block rules of the Resumable Messages beta.